**Q: I figured the storefront and the merchant portal in the commerce-agents retail example each have their own mock catalog. Is that how the backends are built?**

No, they share one catalog. In anthropics/commerce-agents, `api/mock_retail.py` in the retail example defines `MockRetail`, which is the `StorefrontBackend` over the fixtures. Its counterpart, `api/mock_merchant.py`, defines `MockRetailMerchant`, the `MerchantBackend` over that same catalog. When a merchant change is applied, it writes back to the shared catalog. The merchant backend also provides `execute_analysis_query`, which serves the analysis delegate from a read-only SQLite view of the same state.